Take three edits for a Claude API project: a switch to a cheaper model, a lower `effort` setting, and a prompt-caching fix. The caching fix is numbered 1, since it lowers the bill and leaves quality alone. The `effort` edit becomes 2, in the group it shares with budgets. The model switch is 3. This sequence of free wins, then effort and budgets, then model is the application order that `/claude-api cost-optimize` uses for numbering a report's proposed diffs.